Working with metrics, dimensions, entities and saved queries in a dbt project from Claude is covered by a group of seven tools. For metrics there are `list_metrics`, `query_metrics` and `get_metrics_compiled_sql`. For dimensions there are `get_dimensions` and `get_dimension_values`. The remaining two are `get_entities` and `list_saved_queries`. All seven come with the dbt plugin listed in the Claude marketplace.